**Design note: a shared Claude API client for a PHP service**

Our service makes ordinary message calls, streams some responses, and uses the tool runner and the Managed Agents methods, all through one `Anthropic\Client` from the Claude API PHP SDK. Its API key is not scoped to a single workspace, so we have to identify the workspace ourselves.

*Workspace selection.* The choices were `workspaceID:` on every `create()` call or a client-wide `anthropic-workspace-id` header. We chose the header and set it in a middleware, a function that takes a PSR request and a `$next` callable and returns a PSR response.

```php
use Anthropic\Client;
use Psr\Http\Message\RequestInterface;
use Psr\Http\Message\ResponseInterface;

$workspaceMiddleware = function (RequestInterface $request, callable $next): ResponseInterface {
    if (!$request->hasHeader('anthropic-workspace-id')) {
        $request = $request->withHeader('anthropic-workspace-id', 'wrkspc_...');
    }

    return $next($request);
};

$client = new Client(requestOptions: ['middleware' => [$workspaceMiddleware]]);
```

We rejected the client's `extraHeaders`, since they are replaced by the `extraHeaders` that the tool runner and Managed Agents methods send. A header added by middleware does reach those calls. A job that needs another workspace passes `workspaceID:`, which overrides the middleware's value.

*Streaming limits.* Calls to `createStream()` that need their own timeout pass `'streamingTransporter' => new GuzzleClient(['timeout' => 5.0, 'stream' => true])` in `requestOptions:`, where `GuzzleClient` is `GuzzleHttp\Client`. A per-request `'transporter'` would be ignored there. We always keep `'stream' => true`, because dropping it holds back all output until the response is complete and makes the timeout cover the whole stream. With it, the 5 seconds limit only the wait for the response to start, so we add `'read_timeout'` for stalls and handle that error as one from the HTTP client.